**Some agent identity tokens reaching my gateway from self-hosted Claude Managed Agents have no `actor_sub`, even though single sign-on is on. Bug? And what should I do with them?**

It's expected. `actor_sub` names the caller that created the session, and tokens such as these can come without it:

- the token for a tool listing
- the token for a call made by a subagent
- all tokens of a session created with the server API key

How to respond depends on your access rule. Where the rule depends on who the caller is, refuse any tool call whose token has no `actor_sub`. In every case, the gateway still needs an access rule that allows the token's `agent_id` claim, the agent's ID in the API.